**Decision guide: adding a Helm install alongside an existing Claude Enterprise MCP tunnel stack**

**Is this a new tunnel, or another install of one that exists?**
Either way, `values.yaml` contains no token. It carries `tunnel.id` (like `tnl_01...`), `tunnel.domain` (like `abc123.tunnel.anthropic.com`), the Secret names `tunnel.connectTokenSecret: tunnel-connect` and `certificates.setupTokenSecret: tunnel-setup`, and name-to-URL routes under `gateway.config.routes`, for example `search: http://10.0.12.7:9000`. Another install of an existing tunnel repeats that tunnel's ID, domain, and routes.

**How many replicas should another install run?**
All installs of the tunnel together may run three tunnel clients at most. Each pod contains a tunnel client along with the proxy, and the chart names both the pods and the proxy `gateway`. Add `gateway.replicaCount`, whose default is 2, with a value that keeps the total within three.

**Can the install be named `mcp-tunnel`?**
Choose a different name, still containing `mcp-tunnel`, if any of these is true:

| Situation | Exception |
| --- | --- |
| A stack is running in the `mcp-tunnel` namespace | None |
| With Argo CD, an Application or an earlier install's namespace has the name | You reuse your files after a compromise |
| You want another release name | None |

Reusing a name can replace the running stack. The chosen name goes into every step and command for this install and serves as its namespace.

**Which directory?**
A new one, if an existing install is being kept, so that it retains its files.

**Who confirms the ID and domain?**
An Owner compares them with the tunnel's page in claude.ai, using `values.yaml` for Helm or `.env` for Docker Compose. A wrong domain is something the setup component cannot detect.